One online bookstore runs two agents: a hackathon prototype that interns can launch, and a production agent that issues refunds. Both were set up side by side under a single long-lived key.

In Claude Managed Agents (beta), whoever can start sessions in a workspace can reference that workspace's vaults, the stores that hold agent secrets. An intern able to launch the prototype could therefore reference the refund vault. Vaults for workloads with different trust levels belong in separate workspaces.

Each workload is then limited to one workspace. The preferred method is a Workload Identity Federation rule enabled only in that workspace. It gives the application short-lived Claude API access tokens, leaving no long-lived Claude API key to leak. Where federation is not possible, the fallback is an API key scoped to that one workspace.